`claude plugin enable` in Claude Code exits `1` when the plugin is already enabled at the resolved scope, printing `Plugin "formatter" is already enabled`. Its counterpart, `claude plugin disable`, prints `Plugin "formatter" is already disabled` and also exits `1` for a plugin that is already off. To tell this case apart from a real failure when enabling, add `--json`:

```bash
claude plugin enable formatter --json
```

The result then carries `"failureCode": "already_in_goal_state"` and `"alreadyInGoalState": true`, which a script can treat as success.